**Briefing: Promises and Outside Parties in a Product Launch Review**

*Subject:* three categories of the Eight-Category Launch Review Framework, used by the launch-review skill in the Product Counsel plugin (product-legal) from Anthropic's claude-for-legal repository.

**Contractual commitments (category 1).** The question is whether the launch conflicts with any customer-facing promise. Reviewers look at the Terms of Service (ToS), service level agreement (SLA) commitments, marketing materials, published documentation and customer contracts, with particular attention to enterprise master services agreements (MSAs) that carry custom terms. Three findings are listed as common: a new feature that contradicts a ToS restriction, a new dependency with SLA implications, and a feature once marketed as "included" that is moving to a paid tier. Launches with no customer-facing changes skip this category; examples are an internal tool, infra work, or a change users cannot see.

**Third-party interactions (category 5).** Here the trigger is a new vendor, partner or integration. The review establishes whether a contract exists, whether there is a data processing agreement (DPA) if data flows, and whether the third party's failure, in uptime or security, becomes the company's problem. The common findings are a new vendor without a DPA, an integration partner whose data practices differ, and an API dependency that has no SLA. With no new external parties, the category is skipped.

**Marketing claims (category 7).** This category asks whether any claims need substantiation and hands the analysis to the marketing-claims-review skill. It is skipped when the launch has no marketing component, as with a silent launch, an internal feature or a flag flip.